Before asking Anthropic support to withdraw a confirmation that an organization handles no protected health information (PHI), a Claude Platform customer should expect possible fallout. The organization can lose its access to the Enterprise Frontier Safeguards (EFS) beta, and its API requests can fail. Support is the only party able to make the change. While the confirmation stands, PHI is barred from every part of the organization and HIPAA readiness can't be enabled. What Anthropic holds on file is called the no-PHI record.